**We already use the MCP connector with public servers. What changes in a Messages API request when the server sits behind an MCP tunnel?**

Only the `url` changes. With MCP tunnels on Claude Platform (research preview), you list the private Model Context Protocol (MCP) server in the `mcp_servers` array like any other remote server. The request body and the `anthropic-beta` header keep the standard MCP connector format, for example the `mcp-client-2025-11-20` beta. An entry looks like this:

```json
{
  "type": "url",
  "url": "https://echo.YOUR_TUNNEL_DOMAIN_HERE/mcp",
  "name": "echo"
}
```

Keep the two betas distinct: `mcp-tunnels-2026-06-22` is a separate beta that belongs to the Tunnels API. Make the request in the workspace where you created the tunnel.